**Q: Is there a known way to get the claude-quickstarts `openshell/` demo working under rootless Docker?**

One fix worked on the single rootless host tested. There, each sandbox's supervisor container could not reach the NVIDIA OpenShell gateway on `127.0.0.1`, so it was pointed at `10.0.2.2` in `gateway.toml`:

```toml
[openshell.drivers.docker]
grpc_endpoint = "https://10.0.2.2:17670"
```

That address was then added to the server certificate:

```
openshell-gateway generate-certs --output-dir ~/.local/state/openshell/tls --server-san host.openshell.internal --server-san 10.0.2.2
```

The command logs `server TLS certificate refreshed for current SAN set`. Restart the gateway after that; it stays bound to `127.0.0.1`.

The demo's runbook warns that the fix may not carry over. `10.0.2.2` reaches the host only when slirp4netns runs without `--disable-host-loopback`, and Docker's stock `dockerd-rootless.sh` normally passes that flag. That case is untested.